**Timing the removal of engagement state in Zoom Contact Center**

When should a Zoom Contact Center integration discard or archive the state it holds for an engagement? It should do so only after its end-state logic has finished running. Until that point, the state stays in place. This timing rule is the last item of the Context-Switching Contract, which the partner-built Zoom plugin for Claude defines in its Contact Center architecture and lifecycle document.